**Session (Claude Agent SDK)**

A session in the Claude Agent SDK is one conversation. It consists of the prompt history, the tool calls and their results, all of which the SDK writes to disk. Because that record is on disk, the conversation can be continued later with `resume=` in the Python SDK. A session is distinct from the process (the running interpreter) and the container (the process plus its filesystem).